**Q: We've got about forty call sites hitting Claude through one shared SDK client. Does enabling client-side fallback mean editing all forty?**

The fallback setting itself lives in one place. Client-side fallback (beta) is SDK middleware, meaning code that runs around each request, and you configure it once on the client. That single setting covers every request the client sends, so when a model refuses, the SDK retries on the next model in your list and users get an answer without retry code in your app. A few things can still touch call sites. The middleware handles calls to the SDK's beta Messages methods, so calls need to use those. A request that sets `fallbacks` raises an error and should go through a client with no middleware. Keeping a conversation on the fallback model also means passing a state object with its requests.